At home, Ravi can have Claude Code publish an annotated diff as a web page. On the office network, behind a web filter, he asks for the same thing and Claude explains that it's unavailable.

Those pages are Claude Code artifacts, live pages hosted on claude.ai. Whether an organization allows them comes from the organization's policy, which Claude Code loads from `api.anthropic.com`. When Claude Code can't load that policy, artifacts are unavailable, and Claude says why when you ask for one.

If a proxy, VPN, or web filter is involved, the fix is to ask whoever runs it to let `api.anthropic.com` through. Ravi files that request with the network team. Claude Code keeps retrying in the background, and artifacts become available once the policy loads and allows them.